Web fetch arrived on the Claude Platform on September 10, 2025, as a beta tool. With it, Claude could retrieve the full content of sources that were specified to it, and the launch covered two kinds of source: webpages and PDF documents. The word "full" describes what the web fetch tool brought back, which was the complete content of the specified page or PDF.